**Narrowing suggestions with values the user already chose (MCP)**

A travel server that knows a trip departs from JFK can limit its destination suggestions to airports with flights from there. Given the typed text "Bar" for `destination`, it proposes `BCN` for Barcelona and `BGI` for Barbados. The server can do this because the client told it that `origin` was already resolved to `JFK`. In the Model Context Protocol (MCP), whenever a resource template (a parameterized URI such as `travel://flights/{origin}/{destination}`) has several parameters, clients should pass along the ones that are settled. The place for them in the `completion/complete` request is `context.arguments`.